**So is `ttl: "1h"` pointless now on the Fable models?**

No. On Claude Fable 5.2, Claude Fable 5.1, Claude Mythos 5.2 and Claude Mythos 5.1, a keep-alive is usually the cheaper way to cover gaps of 5 to 60 minutes. It repeats the previous request with `max_tokens: 0` to refresh a 5-minute prompt cache entry. Two kinds of request can't be reshaped like that:

- requests using structured outputs (`output_config.format`)
- requests inside a Message Batches request

For those, the 1-hour TTL (time to live) is the option to pick, at 2× base input price for the write:

```json
"cache_control": {"type": "ephemeral", "ttl": "1h"}
```

An invoice extractor that returns structured output every half hour is one example. Streaming alone isn't a reason, since `stream` can be turned off for the keep-alive.